**Q: How did Classmethod work Claude Code into its code review process?**

At the time of Anthropic's customer story, the Japanese cloud integrator was gradually introducing mandatory AI-powered self-reviews before pull requests in several projects. In those reviews Claude Code detected security risks and violations of two design principles: DRY ("don't repeat yourself") and YAGNI ("you aren't gonna need it"). The aim was to catch redundant code and unnecessary complexity before either reached production. Classmethod also used two commands that provided instant context and feedback:

```
/explain-pr
/review-pr
```

The mandatory self-review was described as a gradual rollout covering several projects, not as a finished company-wide rule.